Jasper's listing in the Claude Marketplace presents the plugin as an alternative to relying on PDFs or isolated skill.md files. In the listing's words, "Jasper brings your brand, knowledge, and guardrails into Claude, so every output is on-brand and grounded in your business." The promise that every output will be on-brand is a claim made by the listing for the plugin.